The hookify plugin's help includes three example rules. `block-chmod-777` advises specific permissions because chmod 777 is a security risk:

```markdown
---
name: block-chmod-777
enabled: true
event: bash
pattern: chmod\s+777
---

Don't use chmod 777 - it's a security risk. Use specific permissions instead.
```

`warn-console-log` uses `event: file` and `pattern: console\.log\(` to remind about removing debug logging before committing. `require-tests` uses `event: stop` and `pattern: .*` to ask whether tests were run before finishing.